**`display_name` and `metadata`: the only updatable parts**

`display_name` (`displayName` in Java and PHP, `DisplayName` in C# and Go) and `metadata` are the two fields that can be updated on a `wag` credential, the vault entry for workload authorization grants (beta) in Claude Managed Agents. Fields in `auth` are immutable. Altering one takes an archive or delete followed by a new credential. Write down the current values beforehand, since `scope`, `aud_tenant` and `issuer` have no value on an archived `wag` credential.